**How a Zoom Video SDK Windows sample starts up the SDK**

Getting the Zoom Video SDK ready in a Windows C++ app takes an SDK object and a parameters structure with two fields filled in. One field is the domain, `L"https://zoom.us"`, and the other is the memory mode for raw video data, set to heap. According to the samples reference in the Zoom plugin for Claude, every sample does it this way:

```cpp
IZoomVideoSDK* sdk = CreateZoomVideoSDKObj();
ZoomVideoSDKInitParams params;
params.domain = L"https://zoom.us";
params.videoRawDataMemoryMode = ZoomVideoSDKRawDataMemoryModeHeap;
sdk->initialize(params);
```

The structure is `ZoomVideoSDKInitParams`, and the closing call `sdk->initialize(params);` completes what the reference names the Initialization Pattern.